**Env vars for the Computer Toolset Quickstart?**

Three environment variables configure the Computer Toolset Quickstart in Anthropic's anthropics/claude-quickstarts repository, and each has a default.

| Variable | Effect | Default |
| --- | --- | --- |
| `VNC_HOST` | The VNC server's host | `127.0.0.1` |
| `VNC_PORT` | The VNC server's port | `5900` |
| `MODEL` | The model to run | `claude-sonnet-5-5` |

With none of them set, the quickstart connects to a VNC server on the local machine at port 5900 and runs `claude-sonnet-5-5`. Running a model also requires an Anthropic API key in `ANTHROPIC_API_KEY`.